"The blank slate" is an exercise in Claude Academy's AI Capabilities and Limitations course showing that an AI model doesn't learn from a user's corrections. The user teaches the model something about their work or corrects a mistake, opens a brand-new conversation, and asks a question that assumes the model remembers. Unless a feature such as memory or a project carries the context over, the model starts from zero, because it responds only to what is currently in its context window, the fixed-size workspace it attends to.